Adaptive thinking on Claude Sonnet 5.5, selected with `thinking={"type": "adaptive"}` or by omitting `thinking`, lets the model decide how much to reason about each request, and the decision can be to skip thinking entirely. In that case the response has no thinking block, the content block that would otherwise carry the reasoning. Skipping is most likely on easy prompts and at lower levels of effort, the setting passed as `output_config={"effort": ...}`. Code that reads responses from this model should not assume that a thinking block is present.